Rewording the prompt, editing a tool definition, or dropping thinking blocks between a refused Claude request and its retry breaks a condition for the discounted price. The retry goes to a different model, but those three parts have to be identical to what the refused request sent. The condition belongs to fallback credit, the Messages API beta in which a refusal's `fallback_credit_token` is redeemed on a retry to avoid paying to cache the conversation twice.